# What the Message Batches API Is

Claude Platform offers two ways to run Messages API requests. The familiar way is synchronous: an application sends one request and waits for its response. The other way is batch processing, in which many requests are handed over together and worked through in the background. The Message Batches API is the feature that implements batch processing. Its usage costs 50 percent less than standard API prices, and it raises throughput.

A batch moves through three stages:

1. **Creation.** The developer submits a set of Messages requests, and the system creates a Message Batch that holds them.
2. **Asynchronous processing.** The system works through the batch and handles every request independently of the others.
3. **Polling and retrieval.** The developer polls for the status of the batch and collects the results when processing has ended for all of its requests.

The independence in the second stage has a practical consequence. Since no request relies on another, one batch may contain requests of different types. An image-analysis request, a multi-turn conversation and a plain summarization prompt can all be submitted in the same Message Batch.

The Message Batches API is a stable feature, not a beta. Every active Claude model supports it, so choosing batch processing does not force a move to a special model. It is offered on three platforms: the Claude API, Claude Platform on AWS, and Claude Models on Google Cloud (Anthropic managed).